Tomás, a pharmacologist, asks two things about any new binder: does it also stick to the target's closest relative, and does it recognise the mouse and monkey versions of the protein?

The PD-L1 sample of the binder-gauntlet skill (anthropics/life-sciences) offers a route for each. For the relative, its reference panel has an optional paralogue or counter-target control, the IgV domain of human PD-L2, the closest paralogue of PD-L1. The sequence is UniProt Q9BQ51, fetched as `controls/Q9BQ51.fasta`, and the domain boundaries are chosen from the UniProt annotation. For species cross-reactivity, which falls under the gauntlet's check A6, the mouse and cynomolgus PD-L1 IgV domains are added from UniProt in the same way. Tomás would therefore look up those two entries, choose their IgV boundaries from the annotation as with PD-L2, and add them to the panel.